**Q: Four layers feels like a lot for an Android app that joins Zoom meetings. What's the justification for splitting UI, orchestration, SDK facade and backend signing?**

Three reasons are given in the Meeting SDK Android guide of the Zoom plugin, a partner-built plugin in Anthropic's knowledge-work-plugins repository. First, the split keeps the SDK secret server-side; in this model a backend signing service issues the short-lived signatures or JWTs. Second, it prevents the UI from owning auth/security logic, and the UI layer is defined as an Activity, Fragment or Compose wrapper. Third, it enables a deterministic retry policy on join/start failures. Join and start are two of the steps in the meeting orchestration layer's state machine, alongside init and auth.